`thinking.display` is an optional field of the Claude Messages API that controls how thinking content appears in the response. It exists on the `enabled` and `adaptive` thinking types. With `"summarized"`, thinking is returned normally. With `"omitted"`, the thinking content is redacted, but a signature is returned for multi-turn continuity. The default value depends on the model.

```json
{"thinking": {"type": "adaptive", "display": "summarized"}}
```